**Q: I'm on an older Claude Code build with git 2.56, and worktrees get refused with `could not be resolved`. Permissions look fine. What else could it be?**

Check for a stray `.git` file. Before Claude Code v2.1.302, with git 2.56 or later, the `could not be resolved` ending also appeared when the `<path>` named after `the protected checkout` held such a file. Stray means that the path on the file's `gitdir:` line doesn't lead to a valid git repository.

To recover, update Claude Code and retry. If the path on that `gitdir:` line no longer exists, you can also delete the `.git` file and retry; that option applies only when the path is gone. Leave the worktree itself alone, since the problem isn't in its metadata.